Paths, constraints and the expected report format all belong inside every task that a coordinator agent hands off. The reason is isolation: whatever the coordinator discussed earlier in its own conversation is invisible to the agent receiving the work. This holds for subagents in Claude Managed Agents multiagent sessions, a beta feature in which threads share the container's filesystem while each keeps a separate conversation history.